A systems engineer has Claude Code sessions on more than one machine. In one of them she switched approvals off at launch, yet when Claude tries to message her session on another machine, an approval prompt appears. She wonders whether her launch flag was dropped.

It wasn't. This is a safeguard of cross-session messaging, the feature that lets Claude Code sessions send messages to each other. The `isolatePeerMachines` approval prompt, which covers messages to your sessions beyond this machine, still appears in `bypassPermissions` mode, although that mode disables most other permission prompts and safety checks. It also still appears in interactive terminal plan-mode sessions where bypass permissions are available. She should expect to answer that prompt for such messages, even in a session that otherwise runs tool calls immediately.